**Positive or negative, quickly: a Python example**

Sorting customer comments by sentiment is simple work, and when speed is critical it fits `claude-haiku-5-5` on the Claude API. Three settings shape such a call: the Haiku model ID, a `max_tokens` limit of 1024, and low effort. The last one is written as `{"effort": "low"}` and handed to the `output_config` argument.

```python
import anthropic

client = anthropic.Anthropic()
result = client.messages.create(
    model="claude-haiku-5-5",
    max_tokens=1024,
    output_config={"effort": "low"},
    messages=[{"role": "user", "content": "Classify this as positive or negative"}]
)
```